**Q: I know the Python SDK reasonably well. What does the request look like in the cookbook's moderation helper, and which parameters does it set?**

The Claude Cookbook recipe "Building a moderation filter with Claude" (published March 3, 2024) defines `moderate_text(user_text, guidelines)`:

```python
from anthropic import Anthropic

client = Anthropic()
MODEL_NAME = "claude-haiku-5-5"

def moderate_text(user_text, guidelines):
    prompt_template = """
You are a content moderation expert tasked with categorizing user-generated text based on the following guidelines:
{guidelines}
Here is the user-generated text to categorize:
<user_text>{user_text}</user_text>
Based on the guidelines above, classify this text as either ALLOW or BLOCK. Return nothing else.
"""
    prompt = prompt_template.format(user_text=user_text, guidelines=guidelines)
    response = client.messages.create(
        model=MODEL_NAME,
        max_tokens=1024,
        output_config={"effort": "low"},
        messages=[{"role": "user", "content": prompt}],
    )
    return "".join(block.text for block in response.content if block.type == "text").strip()
```

Two steps precede the return. First, `prompt_template.format(...)` fills the `{user_text}` and `{guidelines}` slots. Second, `client.messages.create` sends the finished prompt as a single message with role `user`. The call sets the model to `claude-haiku-5-5`, `max_tokens` to 1024, and effort to `"low"` through `output_config`. The guidelines and the text both travel inside that one user message.